Banks that a user has linked to Claude remain linked after the paid plan is over, and only the user's own unlinking removes them. The feature that holds those links also becomes impossible to open at that point. Anyone leaving Claude with no intention of returning should therefore do the unlinking while the paid plan is still active. The feature is Personal Finance.